**`domain_already_exists` on an add: use what's there**

`domain_already_exists` in reply to a request that adds a domain entry means that the Bundle already holds an entry with the same `match` and `action`. That entry has the same effect as the one you sent, so use it and skip the new one. Its ID is in `error.details.domain_id`. Domain entries allow or block hosts. This advice applies to adds only, because a refused update leaves its entry as it was. The code comes with status `409` from the Claude Tag API, which is in beta for Claude Enterprise organizations only.